**Q: I tend to accept whatever Claude gives me on big research tasks and close the chat. Is there something that makes Claude remind me to double-check?**

Yes. Anthropic publishes a skill called discernment-nudge for this purpose. Discernment here means judging whether an AI's output is accurate and relevant. The skill detects when a task is complex and prompts Claude to offer nudges toward further validation, so you see what deserves a second look before you leave the conversation. In Claude Academy's example, it triggered after Claude completed a report on workers in the City of Philadelphia. To get it, ask Claude to install the discernment-nudge skill.